# Porting an OpenAPI component to Claude structured outputs

An events app has this component and wants `claude-opus-5-6` to fill it in through structured outputs, the Claude API feature that constrains output to a JSON Schema. The schema is sent raw, with no SDK helper.

```json
{
  "type": "object",
  "properties": {
    "venue": { "type": "string", "nullable": true },
    "tier": { "type": "string", "enum": ["free", "paid"], "nullable": true },
    "seats": { "oneOf": [{ "type": "integer" }, { "type": "string" }] }
  },
  "required": ["venue", "tier", "seats"],
  "additionalProperties": true
}
```

**Step 1: remove `nullable`.** It is not part of JSON Schema, and most such keywords draw a 400 error naming the keyword. For `venue`, a type list that includes `null` replaces it.

**Step 2: treat `tier` differently.** When a schema has `enum`, `const`, or `allOf`, that schema becomes one branch of an `anyOf`, with `{"type": "null"}` as the other. The enum values can stay: strings, numbers, booleans, and nulls are allowed and matched exactly, while complex types are rejected.

**Step 3: swap `oneOf` for `anyOf`.** `oneOf` returns a 400 error, as does `not`. Keep `type` and `properties` out of the object that holds `anyOf`; `title` and `description` are fine there.

**Step 4: close the object.** Any `additionalProperties` value except `false` returns a 400 error.

```json
{
  "type": "object",
  "properties": {
    "venue": { "type": ["string", "null"] },
    "tier": {
      "anyOf": [
        { "type": "string", "enum": ["free", "paid"] },
        { "type": "null" }
      ]
    },
    "seats": { "anyOf": [{ "type": "integer" }, { "type": "string" }] }
  },
  "required": ["venue", "tier", "seats"],
  "additionalProperties": false
}
```

On Claude 5.5 and earlier models some rules differ, and properties that allow `null` count toward a limit on union types.